**Confirming that a session has gone quiet**

A session counts as settled after an unpause on a self-hosted Claude Managed Agents server when it is `idle` and one more test passes: its newest `session.status_idle` event shows `stop_reason.type` `budget_reached`, or no `session.thread_status_running` event follows the last interrupt. Listing events with `order` as `desc` puts the newest first. An administrator checks every unended session, plus those of unpaused coordinators using the agent, a few seconds after each attempt. Several attempts may be needed, because closing open calls can let the agent answer an earlier message and use tools. Each attempt is a lone `user.interrupt` event.